Searching the Anthropic Go SDK for a way to launch her MCP (Model Context Protocol) server, the author of a model-railway layout planner finds nothing that makes a connection. She is looking in the wrong module. In the SDK's MCP sample, the client and session come from `github.com/modelcontextprotocol/go-sdk/mcp`, imported under the alias `mcpsdk`, while Anthropic's own `mcp` package converts the tools for the beta tool runner that loops over Claude's tool calls.

```go
import (
    "github.com/anthropics/anthropic-sdk-go/v2/mcp"
    mcpsdk "github.com/modelcontextprotocol/go-sdk/mcp"
)

mcpClient := mcpsdk.NewClient(&mcpsdk.Implementation{Name: "my-app", Version: "1.0.0"}, nil)
session, err := mcpClient.Connect(ctx, &mcpsdk.CommandTransport{Command: exec.Command("mcp-server")}, nil)
if err != nil { log.Fatal(err) }
defer session.Close()
```

`NewClient` builds the client from a name and version. `Connect` receives a `CommandTransport` wrapping the `mcp-server` command and hands back the session, which must not be closed before the runner is done.